**Why a contract review can feel written for someone else**

A review that "feels like it was written for someone else's contracts team" is what default playbook positions, a default escalation matrix and default house style produce. The stated remedy is specificity: the team's actual LoL (limitation of liability) cap, escalation thresholds and one-thing deal-breaker. Those answers land in one plain-text file read by all of the plugin's commands, and none of them is permanent. This reasoning appears in the cold-start-interview skill of the commercial-legal plugin in Anthropic's claude-for-legal repository.